Five kinds of design knowledge each get their own file in the Skill that Claude builds in a Claude Academy example. Questions to ask before delivery go in DESIGN_INTERROGATION.md, and more than 400 visual techniques, grouped by what they achieve, go in TECHNIQUE_CATALOG.md. Exemplars to learn from sit in REFERENCE_LIBRARY.md. An 8-phase process for refinement is written in ELEVATION_PROTOCOL.md, while guidance on pairing expertise with restraint fills DESIGN_PHILOSOPHY.md. The main instruction file that accompanies these five references is design-elevation/SKILL.md.